# Maintaining Code at Scale: Spotify Before Its Coding Agent

Spotify, described in Anthropic's case study as the world's most popular audio streaming subscription service, served more than 713 million users across 180+ markets when the study was written. Its catalog offered over 100 million tracks, 7 million podcast titles and 350,000 audiobooks. The software behind the service is spread over thousands of repositories, and its upkeep is constant: languages are modernized, frameworks upgraded, dependencies updated and configurations changed.

The company's first layer of control is Backstage, a homegrown internal developer portal (IDP). Backstage standardizes the way components are built and ensures clear ownership, which gives developers and tools a more consistent, predictable environment. The case study links this to automation with the principle "You can't safely automate what you don't understand."

A second layer arrived in 2022 with Fleet Management, a framework for applying code changes across dozens, hundreds or thousands of repositories at once. It was Spotify's first major step toward large-scale automated code changes, and by the time of the case study around half of the company's pull requests were being driven through it.

Fleet Management nevertheless had a ceiling. Every transformation required an engineer to write a deterministic script, using either abstract syntax tree (AST) manipulation or regex patterns. Because such scripts demanded specialized expertise, most automated changes were limited to simple modifications. Complex semantic migrations, which call for understanding context and exercising judgment, remained labor-intensive manual work. Spotify needed a way to automate transformations that depend on the meaning of code and not only its structure, and it later added an agent built on the Claude Agent SDK to Fleet Management for such migrations.